Someone who wants Claude to work with live cryptocurrency market data, such as a token's current price quote, its order book, a conversion or a candlestick chart, can find a plugin for that purpose in the Claude marketplace. The listing describes this information as real time and as covering cryptocurrency tokens from Crypto.com. That plugin is named Crypto.com, and its page at claude.com/marketplace/plugins/crypto-com offers the option to add it to Claude.